**Q: I've been writing my MCP tool handlers as `async ({ query }, { notify }) => ...` so I can push progress updates. That's the right shape, isn't it?**

No. According to the `apps-sdk-messages.md` reference in the `build-mcp-app` skill of the `mcp-server-dev` plugin, the handler's second argument, `extra`, is a `RequestHandlerExtra`, and there is no `{ notify }` to destructure from it. Progress goes through `extra.sendNotification`. Keep the argument whole, as in `async ({ query }, extra) => {...}`, and read the token that the client sent in the request's `_meta`:

```typescript
const token = extra._meta?.progressToken;
```

When that token is not `undefined`, call `await extra.sendNotification` with `method: "notifications/progress"` and pass the token as `progressToken` in `params`.